# How to Show Only the Features a Zoom App Can Use

A Zoom App can load in several surfaces of the Zoom client, such as the meeting sidebar (`inMeeting`), the main client panel (`inMainClient`) or Team Chat (`inChat`). These surfaces are called running contexts, and not every API of the Zoom Apps SDK is available in every one of them. The zoom-apps-sdk skill, part of the partner-built Zoom plugin for Claude in the anthropics/knowledge-work-plugins repository, handles this in its running-contexts guide by asking the SDK at runtime.

**Step 1. Fetch the supported list.** Call `zoomSdk.getSupportedJsApis()` and take the `supportedApis` property from the result.

**Step 2. Test for In-Client OAuth.** When `supportedApis` includes the string `'authorize'`, In-Client OAuth is available. The guide's example shows its auth button only in that case.

**Step 3. Test for the Layers API.** When the list includes `'runRenderingContext'`, the Layers API is available. This is the API behind the contexts in which the app takes over video rendering: `inImmersive`, a full-screen custom layout that replaces gallery view, and `inCamera`, an overlay on the user's camera feed. The example shows its Layers button only after this test passes.

Put together, the guide's code reads:

```javascript
const { supportedApis } = await zoomSdk.getSupportedJsApis();

if (supportedApis.includes('authorize')) {
  // In-Client OAuth is available
  showAuthButton();
}

if (supportedApis.includes('runRenderingContext')) {
  // Layers API is available
  showLayersButton();
}
```

The two `if` blocks are independent, so the app may display both buttons, one of them, or neither, depending on what the list contains.